**What does an AI agent need before it can take on-call duty?**

Four things, according to Sachin Malhotra, the Anthropic Continuous Integration (CI) engineer who built the company's on-call agent for CI incidents on Claude Tag. In his August 18, 2026 article he listed them with the purpose of each:

- **Memory**, so the agent remembers what's been done.
- **Connections and access**, so it can investigate, understand and act.
- **Schedules**, so it knows when to get back to work.
- **Instructions**, so it knows what to do.

In his team's setup, Claude Tag holds memory across the on-call Slack channel, while the standing instructions live in markdown files committed to a GitHub repository.